**The deployment platform decides the route**

Where an application runs Claude determines how its owner gets Anthropic to stop storing prompts and responses at rest, apart from legal and misuse exceptions. A Claude Platform on AWS customer goes to their Anthropic account representative, as does a customer of Claude Models on Google Cloud (Anthropic managed). A Claude API customer approaches the Anthropic sales team. A Claude in Microsoft Foundry customer follows Foundry-specific guidance, which also covers where the arrangement is enabled. All of these routes concern zero data retention (ZDR), meaning Legacy ZDR.